**Q: Our load balancer can't look inside JSON bodies, but we'd like to route MCP tool calls based on an argument. Any built-in way to do that?**

Yes, use the `x-mcp-header` extension property. In the Model Context Protocol (MCP) specification version 2026-07-28, it lets a server designate particular tool parameters to be mirrored into HTTP headers when the Streamable HTTP transport is in use. Network intermediaries such as load balancers, proxies and web application firewalls (WAFs) can then route and process requests by parameter value without parsing the request body.

Choose those parameters carefully. Header values are visible to network intermediaries, so server developers SHOULD NOT mark sensitive parameters like passwords, API keys, tokens or PII with `x-mcp-header`.